**Got a 503 writing our Claude IP allowlist. Fire it again right away?**

Wait a few seconds and read the list first. On the Admin API's IP allowlist endpoints (beta, `admin-ip-allowlist-2026-10-22`), a 503 means the list couldn't be read or saved, or the save couldn't be confirmed, so your write may have landed. The same doubt follows a timeout or an automatic retry. A refused request is different: it saves nothing.

Check with the Python SDK:

```python
client = anthropic.Anthropic()

allowlist = client.beta.organization.ip_allowlist.retrieve()

print(f"ranges: {', '.join(allowlist.ip_ranges)}")
print(f"version: {allowlist.ip_ranges_version}")
```

If your change isn't there, try again. Repeating a write that was already saved changes nothing, provided nothing else modified the list in the meantime.